# Timeline of a data-consolidate run

The `data-consolidate` skill of Anthropic's Claude for Manufacturing plugin turns a plant's exports and connector data into one dataset. Its instructions to Claude follow a fixed order.

**Setup.** The plant setup is found first. The command is run from the task's own folder, without changing directory into the plugin:

```
python3 -I <this skill's folder>/../../shared/scripts/plant_setup.py find
```

The `setup_page_first` step comes next, followed by reading the profile at `profile_path` and any rate at `rates_path`.

**Identification.** The export folder is read, and each file is recognized by its name and its header signature.

**Freshness report.** The timestamp and coverage window of every source are reported. This happens before anything is joined.

**Live pull.** The ERP (the enterprise resource planning system, NetSuite or Infor M3) and any live CMMS maintenance connector are queried, scoped to the same window.

**Normalization.** Keys, the identifiers used to match records, are normalized, and every rule that fires is logged.

**Join.** Records are joined around five anchors: part, production work order, sales order, lot and asset.

**Classification and proposal.** Every key left unmatched is sorted into one of eight mismatch classes and paired with a proposed fix, so the user receives corrections to consider and not merely a count. Nothing is applied without a yes.

**Output.** The run ends by emitting the dataset, in XLSX, and the data quality report, in HTML.